# Decision guide: `~/.aws` or another folder for Claude Desktop SSH sessions on Amazon Bedrock

In a Claude Desktop SSH remote session on Amazon Bedrock, the Claude Code engine can sign in with an AWS profile stored on the host (Claude Desktop 7.37095.0 or later, Linux or macOS hosts). The profile's files sit in `~/.aws` or in the folder that the `inferenceBedrockAwsDir` key names. Four questions settle the choice.

**Is it a single sign-on profile?** Keep it in `~/.aws`, on the host and on the device. The command `aws sso login` writes its token to `~/.aws/sso/cache` no matter which folder holds the profile. If the profile is moved elsewhere, the engine doesn't sign in on a host that reaches AWS only through a proxy.

**Can Claude Code read `~/.aws`?** It runs as the user and needs read access to the files. When security software shuts it out, the options are an exception or another folder, agreed with the security team.

**Can the device's files move too?** `inferenceBedrockAwsDir` governs the device as well as the host, so the files on both machines must be in the named folder. Pick a folder under the user's home directory, such as `~/corp-aws`, and never the home directory itself. If you choose another folder and leave `inferenceBedrockProfile` unset, the engine uses the profile `default`.

**Is the path clean?** This check applies to either choice. Every folder name in the path on the host, counting the home directory's own name, is limited to letters, digits, and these characters:

```
. _ @ + = : ~ -
```

A name with anything else gets the session refused with `Couldn't start Claude Code on <host>`.